**Two needs: a weekly report agent on a timer, and a way to redirect an agent mid-task. I was going to build both around my own cron job. Is that the only route?**

Claude Managed Agents (beta) has a feature for each. Scheduled deployments run your agent on a recurring cron schedule, which fits the weekly report. The session event stream is how you handle events and steer the agent while it runs, which fits the mid-task redirect.

A session is a running agent instance, and events are the messages passed between it and your application: user turns, tool results and status updates. In the Python SDK, `client.beta.sessions.events.stream(session.id)` opens the stream and `client.beta.sessions.events.send(...)` sends events to the session.